Data subject requests and discovery holds are examples of common inquiries that the Legal plugin for Claude answers with templated responses. Some situations shouldn't receive a templated reply, and built-in escalation checks exist for those cases. The checks and the use of configured templates belong to the plugin's `legal-response` skill, while the command that creates templated responses is `/respond`.